**Q: If I unshare a Claude Design project, I assume the person can keep opening the preview for a while. How long does that last?**

There is no such waiting period. When you remove someone's access to a Claude Design preview, they are locked out right away.

Entry to a preview is governed by signed tokens, which are short-lived passes proving that a person is allowed in. Claude does not accept a token once and then stop checking. Every time someone opens the preview, Claude compares the token with your sharing permissions again, which is why the person you removed can no longer get in.